The reason behind a message on the risk detection page often isn't on the page at all. On a self-hosted Claude Managed Agents server, "Last check couldn't start" is a typical case: the cause is written to the server log. Search that log first, and leave any restart until afterward.

With Docker Compose, use:

```
docker compose logs migrate cma-server
```

For a Kubernetes install, use:

```
kubectl -n cma-server logs -l anthropic.com/role=server --tail=-1 --prefix
```